**Speeding up an incident assistant, and finding out who prices it**

During outages, a telecom's on-call engineers paste logs into an assistant built on Claude Opus 5.6 and read its suggestions as they appear. The company uses Claude Models on Google Cloud (Google managed). Engineers want the text sooner, and the finance partner wants to know whose rate applies.

Fast mode answers the first request. On December 21, 2026, it launched for Claude Opus 5.6 on Claude Models on Google Cloud (Google managed). Setting this on a Messages API request yields faster output:

```json
{ "speed": "fast" }
```

As for cost, fast mode carries premium pricing, and on this Google-managed platform Google Cloud sets the prices. The finance partner should therefore take the figures from Google Cloud when estimating what the incident assistant will cost with `speed: "fast"` enabled.